**Phase 2 (Research) of the asset-comps skill**

Phase 2 (Research) is a stage of the asset-comps skill in Anthropic's anthropics/life-sciences GitHub repository. It runs when the workflow state reads:

```
current_phase == "research"
```

Its objective is to gather detailed information on each competitor of the subject asset, which is the asset the comparison is built around. Depth follows each competitor's threat level: Level 1 competitors get exhaustive coverage, and Level 4 competitors get minimal coverage.